The `_additionalProperties()` method, spelled with a leading underscore, reads undocumented properties from a Claude API response in the Anthropic Java SDK. It is the response-side counterpart of `putAdditionalHeader`, `putAdditionalQueryParam` and `putAdditionalBodyProperty`, which set undocumented parameters on requests. Both belong to the SDK's support for undocumented or not yet supported parts of the API, alongside the types that cover the documented parts.